**Q: Roughly what does the EFS rollout look like, start to finish? We use Claude through AWS, and I'd like to just click through it and fix mistakes afterward.**

Hold off on clicking, because some choices in the Enterprise Frontier Safeguards (EFS) setup can't be reversed. Make a plan before you change anything.

For Claude Platform on AWS, the work is done in the Claude Console, which you launch from the AWS Console. It comes in three parts:

1. **Add cloud resources.** These are your storage buckets and encryption keys.
2. **Turn on EFS for a workspace.**
3. **Check your setup.**

One example of a choice you can't take back is attaching a customer-managed key, which is permanent. EFS is currently in beta.